**Q: Why does `CLAUDE_CODE_AUTO_COMPACT_WINDOW` have no effect in Claude Desktop's Code tab? I set it to a small value, next to my gateway address.**

The small value beside a gateway address explains it. Claude Code 2.1.332 (November 25, 2026) changed Claude Desktop's Code tab on Anthropic's API to ignore a `CLAUDE_CODE_AUTO_COMPACT_WINDOW` under 200K when it is in your own settings beside a gateway address. All of those conditions define the change: the Code tab, Anthropic's API, a value under 200K, and your own settings with a gateway address. Use this command instead:

```
/autocompact
```